# Design note: telling a spend cap from a rate limit on the Claude API

**Problem.** A job runner treats every 429 as temporary. On the Claude API, though, both hitting a rate limit and reaching the monthly spend cap produce a 429 `rate_limit_error`. The spend-cap variety continues to fail until access resumes.

**Signal.** An error code, found at `error.details.error_code` on some errors, identifies one cause when a `type` spans several. The Messages API adds one to the spend-cap response:

```json
{
  "type": "error",
  "error": {
    "type": "rate_limit_error",
    "message": "You have reached your API usage limits: ...",
    "details": { "error_code": "enforced_spend_limit_reached" }
  },
  "request_id": "req_018EeWyXxfu5pfWkrYcMdjWG"
}
```

**Messages API jobs.** The runner handles the class for this code ahead of the general 429 class, because the general class also catches its subclasses.

| SDK | Handle first | Handle second |
| --- | --- | --- |
| Python | `anthropic.EnforcedSpendLimitReachedError` | `RateLimitError` |
| TypeScript | `Anthropic.EnforcedSpendLimitReachedError` | `RateLimitError` |
| C# | `Anthropic.Models.AnthropicEnforcedSpendLimitReachedException` | `AnthropicRateLimitException` |

When the first class matches, the runner pauses its queue.

**Claude Managed Agents jobs.** Other APIs that return this 429, Claude Managed Agents among them, omit the code. The `message` is then the only difference between the two causes. Matching that text was rejected, since the message shouldn't be matched in code. The runner bounds its retries after any 429, so a spend cap can't trap it in a loop.

**Unknown codes.** The list of codes, published under `ErrorDetails` in the API reference, can grow. An error that has no code, or has one that the runner doesn't recognize, goes to the handler for its `type` or HTTP status.